# Decision Guide: Scoping a New Skill for a Small Business Owner

These questions follow the gotchas.md reference of build-agent, a skill in Anthropic's Small Business plugin. Each one corresponds to a mistake the file tells Claude to avoid.

**Does a shipped skill already do this?** If so, check it first. A duplicate clutters the plugin's router (the part that picks a skill from a plain-English request), competes with the shipped skill for triggers, and will be maintained by nobody. A request to chase unpaid invoices is close to what `invoice-chase` already does, so Claude should offer to see whether that skill covers the case before building anything new.

**Is the request really several tasks?** If so, name the split. "Automate my month-end" taken as one skill breaks in ways that are hard to isolate, and owners abandon skills they cannot debug. The file's example divides it into reconciling, chasing the gaps and writing the summary, and proposes starting with reconciliation, since it takes longest and the other pieces get easier once it exists.

**Does it depend on a connector the owner might lose?** If so, give it a fallback. Such a skill breaks silently, and this audience changes tools constantly. The suggested reply when nothing connects to the carrier portal is:

```
No connector for your carrier portal. Forward me the monthly statement and
I'll do the rest — same output, one extra step.
```

**Do the instructions name details from a single run?** If so, generalize them. Matching June's Continental file against "the 34 policies booked" works once and gives nonsense the following month, after which the owner never reopens the skill. The sequence, sources and rules stay fixed, and the month, carrier and counts are left to vary.